Streamlining internal processes across teams and departments is the purpose for which one online trading firm deployed Claude for Work. The firm is IG Group, which Anthropic's Claude Enterprise case study presents as a global leader in online trading and financial services. The focus is on the company's own employees and internal work, spread across multiple departments instead of a single team.